**Q: My understanding is that the launch dashboards described by the Claude Code team show live numbers instead of a one-time export. Correct?**

Correct. Kevin Martin's December 16, 2026 article on the Claude Code team's use of Artifacts says that when a product launches, the Data Science team creates a dashboard artifact with Claude Data. This standing dashboard pulls live data through connectors, so the team can track KPIs and trend lines. It becomes the team's reference for what it knows about the product, and people keep coming back to it. When the team wants to track another metric, it asks Claude to add it.